Would an extra space slip past the guard? Oksana, who maintains build scripts for a game studio, asks this after seeing a cleanup command typed with two spaces between the command and its flags.

For `block-dangerous-rm`, an example rule of the hookify plugin (anthropics/claude-plugins-official), the extra space makes no difference. Hookify rules use regex patterns to catch unwanted behavior, and this one sets three relevant fields:

```yaml
event: bash
pattern: rm\s+-rf
action: block
```

The rule watches `bash` events. Its pattern matches `rm`, then one or more whitespace characters (the `\s+` part), then `-rf`. A command such as `rm -rf /tmp/test` matches, and the same command with two spaces after `rm` matches too, because `\s+` accepts any run of whitespace at least one character long. Whenever the pattern matches, the action taken is `block`.